To make a Claude Managed Agents agent run its model requests in the US, choose `"us"` when creating it; the only other accepted value is `"global"`. The choice goes inside the `model` object, the same place that holds `effort` and `speed`, under the key `inference_geo`. In the Python SDK (0.121.0 or later), with the beta header passed:

```python
import anthropic

client = anthropic.Anthropic()
MODEL = "claude-sonnet-5-5"
agent = client.beta.agents.create(
    name="us_records_analyst",
    model={"id": MODEL, "inference_geo": "us"},
    system="You answer questions about the records you are given, concisely.",
    tools=[{"type": "agent_toolset_20260401"}],
    betas=["managed-agents-2026-04-01"],
)
print("inference_geo:", agent.model.inference_geo)
```